**Authenticating a Rust program without an API key variable**

A Rust program can authenticate through Anthropic's Rust SDK even when the environment holds no API key and no auth token. With `ANTHROPIC_API_KEY` and `ANTHROPIC_AUTH_TOKEN` both unset, three candidates are tried in turn and the earliest match wins: a profile chosen by name in `ANTHROPIC_PROFILE`, then a workload identity described by environment variables, then the active profile. The method that performs this search is `build`, on the SDK's builder. A credential set on the builder, or a custom `authorization`, `api-key` or `x-api-key` header, turns the search off.